**Verify failed on our AWS KMS key in Claude. The person who wrote the policy dropped the `Condition` block as "optional". Related?**

Yes. When you use customer-managed encryption keys (CMEK) with AWS KMS, verification fails if the `kms:EncryptionContext:anthropic:org_uuid` condition is missing. Put it back in the `AllowAnthropicCMEKCrypto` statement:

```json
{
  "Sid": "AllowAnthropicCMEKCrypto",
  "Effect": "Allow",
  "Principal": {
    "AWS": "arn:aws:iam::915198916910:role/anthropic-cmek-client-us"
  },
  "Action": ["kms:Encrypt", "kms:Decrypt"],
  "Resource": "*",
  "Condition": {
    "StringEquals": {
      "kms:EncryptionContext:anthropic:org_uuid": ["<ORGANIZATION_UUID>"]
    }
  }
}
```

Replace `<ORGANIZATION_UUID>` with your Anthropic organization ID, the UUID without the `org_` prefix. The condition belongs to this encrypt-and-decrypt statement; the `AllowAnthropicCMEKDescribe` statement, which allows `kms:DescribeKey`, has none.